**ZIP requirements of `validate_archive`**

`validate_archive`, part of the Claude Enterprise Plugins API, places three conditions on the marketplace `.zip` it receives. The size is at most 32 MB. The compression is DEFLATE or STORE and nothing else. The contents sit either at the root of the archive or inside one wrapping folder, the layout a Git host's download produces. For such downloads, `commit_sha` in the report is copied from the commit the host wrote into the ZIP comment field, if there is one, and the value is not verified.